**Held-back output: final result or late result**

Held-back output, in Claude API async tools, is interim output that can't be sent yet. It arises when Claude's response was left out of `messages` and the last `user` message still has the call's first running result, the initial `status: "running"` block, where output doesn't belong. One route is patience: keep waiting and put the output in the call's final result. The quicker route is to send the request again, let Claude respond, and then deliver the output as a late result, meaning a further `tool_result` for the same call.